An agent that Femi supervises posts all of its commands to one address, so the path tells him nothing. He has to look at what is being sent before he can say yes or no.

In `srt-proxy` from Anthropic Sandbox Runtime, the decider (the process that approves requests) can answer with `need_body`. The proxy then sends up to `max` bytes, where `max` ranges from 1 byte to 32 MiB, as base64 in a `body` frame.

```json
{"t":"verdict","id":7,"action":"need_body","max":1048576}
{ "t": "body", "id": 7, "data": "<base64>", "cut": true }
```

`cut` is present when the body was longer than `max`. The decider then answers with an allow or a deny. A request gets one `need_body`, and a second breaks the protocol, so Femi has to choose `max` the first time. While the proxy is reading the body, the decider may only end the request with a deny.